# Code review: moving an agent to a self-hosted environment

The change under review points a Claude Managed Agents (beta) agent at a self-hosted environment on the Claude API, so that a worker process on the team's host runs its tool calls. The Python SDK code reads:

```python
session = client.beta.sessions.create(
    agent=agent_id,
    environment_id=environment_id,
)

client.beta.sessions.events.send(
    session.id,
    events=[
        {
            "type": "user.message",
            "content": [{"type": "text", "text": "Summarize the open orders."}],
        },
    ],
)
```

**The calls are correct.** `sessions.create` takes the agent and the self-hosted environment's ID, and `sessions.events.send` delivers the task as a `user.message` event holding a text block.

**On the error seen in an earlier draft.** The author had attached a `file` resource and received a 400:

```text
Environment env_... is a self-hosted environment. `resources` are not supported with self-hosted environments.
```

The wording speaks of `resources` as a whole and never identifies the one at fault, so it can look like a ban on all of them. A `memory_store` resource is accepted, while `file` and `github_repository` are refused.

**On the orders database.** The description says that the move is needed because the MCP server in front of the database is private. These are separate concerns. Self-hosting governs where code executes, and an MCP tunnel governs how Anthropic reaches MCP servers in the team's network. A cloud sandbox session could already reach this server by tunnel, and a self-hosted session can use tunneled or public servers. If the team wants both execution and tool access inside its boundary, combine the two features. To go without a tunnel, expose the MCP server as custom tools served by the worker.